Stopping an agent on a self-hosted Claude Managed Agents server costs sandbox state. The agent's session sandboxes end, idle ones among them, and so do the sandboxes of coordinators' sessions where the agent is in the middle of a command. A later unpause recovers none of their processes or logs, and no files outside a `/workspace` volume. The request that does this is `POST $ANTHROPIC_BASE_URL/v1/agents/{agent_id}/pause`. Send it without a body, with three headers: `anthropic-version: 2026-10-21`, the beta header `anthropic-beta: managed-agents-2026-04-01`, and one authentication header carrying the server API key or a single sign-on token.